Yesterday a drone mapping company uploaded a plugin build that adds a new command, but the plugin's record still lists the old contents and the old version label. The developer assumes the upload was lost.

The Plugins API for Claude Enterprise tracks two version IDs on each plugin, both prefixed `pluginver_`. `latest_version_id` is the newest version, and `served_version_id` is the one members get. The fields `display_name`, `description`, `manifest_version`, `content_scan`, `components`, and `reach` all describe the served version, so they keep their old values until the new build is served.

If the two IDs differ, a newer version is stored but not served, and `GET /v1/organizations/plugins/{plugin_id}/versions` lists the version history. Because the plugin record follows the served version, one call to `GET /v1/organizations/plugins` shows what members are being served across the organization.